A developer at a golf course management company tries to save a brand-new tee-time agent that points at the course's tool server, and the save is rejected while the login work is still in progress.

This can happen with self-hosted Claude Managed Agents when Keycloak accepts the deployment's workload authorization grants. Until the deployment's operator has set up their server, the deployment can refuse to save an agent that names the MCP server.

The order of work follows from that. During setup, the Keycloak administrator adds a user for every existing agent and subagent, using the ID and scopes that the operator supplies. After the operator has set up their server, the administrator repeats the same steps for each new agent, including the tee-time one: add a user, assign its roles, and link it to the agent.